**What should I send when Claude Desktop won't install or configure properly?**

*I'm setting up Claude Desktop on our third-party provider and the configuration isn't taking. Who do I ask, and will a diagnostic file contain people's chats?*

Installation and configuration problems with Claude Desktop on 3P go to your Anthropic account team. Generate a diagnostic report first, from **Help > Troubleshooting > Generate Diagnostic Report**, and send them the file.

Conversations aren't included in the report. That doesn't make it free of user content, however: log lines can quote text from a file, a message, or a tool's output. Review the files before you send them.